# Handover memo: taking over EFS customer onboarding

Priya,

You're inheriting our onboarding of customers to Enterprise Frontier Safeguards (EFS) on Claude Platform. Here are the points I wish I'd been told at the start.

**Know which path we're on.** There are two. In the standard one, we check the customer's eligibility, create and mark their user profile, and wait for Anthropic to approve it. The other is for platforms that Anthropic told their customers apply directly. It takes the place of those three steps and uses no eligibility list or matching script. We received no such notice, so we follow the standard path.

**Check your credential.** Our organization is set up to offer EFS, which is one prerequisite. Another is a credential for onboarding calls. It needs the Developer role or higher, and it has to be issued from the organization that carries our customers' traffic.

**Watch the version field in the Claude Console.** An Organization Admin marks a customer either through **Add user profile** on the User profiles page or by turning on **EFS eligible** on a profile that already exists. **Eligibility list version** defaults to the newest list. If our match ran against an earlier version, pick that one yourself before finishing.

**Approval isn't always the end of setup.** Some customers hold their own key and bucket. For them, setting up the customer's bucket and key is the step that follows the wait for Anthropic's approval.

Good luck,
Tomás